An online furniture store's shopping assistant sends the same long catalog with every customer question. Before a sale weekend, the team calculates that it must push about 10,000,000 input tokens a minute through the Claude API, while its limit is 2,000,000 input tokens per minute (ITPM). It prepares to ask for a fivefold increase.

Prompt caching may close the gap with the limit unchanged. The API's default ITPM limits skip tokens read from the cache. With a 2,000,000 ITPM limit and an 80 percent cache hit rate, 2M uncached tokens plus 8M cached tokens add up to 10,000,000 total input tokens per minute.

The team caches the catalog and budgets for the reads. Cached tokens are still billed, at the cache read rate, which is a fraction of the base input price and differs from model to model.